**Q: We've got lots of Agent Skills across several teams, and a flat list on our MCP server would be a mess. Can we group them somehow in the URIs?**

Yes. In the Model Context Protocol (MCP) Skills Extension, SEP-2640 (created 2026-04-23, Final), skills are addressed as `skill://<skill-path>/<file-path>`, and every `<skill-path>` segment before the last is an organizational prefix that the server chooses. Servers MAY arrange skills hierarchically by domain, team, version or any other axis. The final segment has to be the skill's `name`.

```
skill://acme/billing/refunds/SKILL.md
skill://git-workflow/SKILL.md
```

The first URI has the prefix `acme/billing` and the name `refunds`. The second has no prefix at all, and its name is `git-workflow`, which shows that a prefix is optional.